**Getting, syncing and deleting a Zoom Phone user's call history**

When an integration works with one Zoom Phone user's call history, it builds on the path `/phone/users/{userId}/call_history`. A GET there fetches the history (`phoneUserCallHistory`). A GET on `/phone/users/{userId}/call_history/sync` performs the sync (`syncUserCallHistory`). A DELETE on `/phone/users/{userId}/call_history/{callLogId}` is the removal call, named `deleteUserCallHistory`. The Zoom plugin in Anthropic's knowledge-work-plugins repository inventories these endpoints in its Zoom Phone API reference.